Jonas recently became a Community Moderator for the Model Context Protocol (MCP) project. A Code of Conduct report arrives about an argument on Discord, and Jonas was one of the people arguing. He is tempted to handle it quickly since he knows the details, but he must recuse himself. An incident that a moderator is party to goes directly to the Core Maintainers, the project's technical leadership.

For other incidents, his duties are to watch community channels, Discord and GitHub Discussions among them, for Code of Conduct violations, and to triage and respond to reports. Serious or complex incidents are escalated to the Core Maintainers. Jonas coordinates with the other moderators so that enforcement stays consistent, records the moderation actions he takes, and keeps incident details confidential.